# Kinds of client tools in a Claude API request

A client tool is declared in the top-level `tools` parameter of a Claude API request. Entries in that parameter take three shapes, which differ in how the tool is identified.

**User-defined tools** are described entirely by the developer. The definition includes a `name`, a `description` and an `input_schema`. The description is detailed plain text saying what the tool does, when it should be used and how it behaves. The schema is a JSON Schema object defining the parameters the tool expects. A fourth field, `input_examples`, is optional and holds an array of example input objects.

**Anthropic-schema client tools**, such as the bash tool and the text editor tool, are declared by a date-versioned `type`. Each of them accepts its own set of fields.

**Client toolsets** bundle several tools in one entry. Computer use and browser use work this way: a single entry with no `name` declares a fixed set of member tools.

Optional properties attach differently depending on the shape:

| Property | Single tool definition | Client toolset |
| --- | --- | --- |
| `cache_control` | On the definition | On the entry |
| `allowed_callers` | On the definition | On the entry |
| `defer_loading` | On the definition | Set for each member |

Any single tool definition can also carry the optional `strict` property.

Tool definition is a stable feature on the Claude API, Amazon Bedrock (bedrock-runtime included), Claude Platform on AWS, Microsoft Foundry, and Claude Models on Google Cloud in both its Anthropic managed and Google managed forms.